Suppose a request made with the Anthropic SDK is logged on the way out, then a timer starts, then the timer stops when the response arrives, and finally the response is logged. That sequence comes from registering two middleware (request and response interceptors) in a specific order: logging first, timing second. Because the earlier registration becomes the outer layer, the timing middleware's "before" and "after" code both fall between the logging middleware's two halves. In Python the registration is `Anthropic(middleware=[logging_middleware, timing_middleware])`, where both names are functions you write.